**Q: How do I pass arguments to a tool in the MCP Inspector, and what do I get back?**

Select the tool and the MCP Inspector, the browser-based tester in the Python MCP SDK, shows a form for testing it. In version 1 of the inspector that form appears in the right panel. Type the tool's inputs into the form and run it, using "Execute Tool" in version 2 (the version `mcp dev` now starts) or "Run Tool" in version 1. The inspector executes the tool and displays the results: whether the call succeeded, plus any data the tool returned.